A language-tutoring startup runs an agent on Claude Models on Google Cloud (Anthropic managed) that keeps notes about each learner between lessons. The backend must create and retire these note collections, while the curriculum team should only browse them.

The collections are memory stores, and Google Cloud IAM guards them with six permissions:

| Permission | Covers |
| --- | --- |
| `memoryStores.create` | `POST /v1/memory_stores` |
| `memoryStores.get` | Reading a store and its contents |
| `memoryStores.list` | `GET /v1/memory_stores` |
| `memoryStores.update` | Changing a store and its memories |
| `memoryStores.archive` | `POST /v1/memory_stores/{memory_store_id}/archive` |
| `memoryStores.delete` | `DELETE /v1/memory_stores/{memory_store_id}` |

The predefined roles `roles/claude.user` and `roles/claude.admin` hold all six, so `roles/claude.user` is enough for the backend. The curriculum team gets `roles/claude.viewer`, which holds only `get` and `list`. Both grants are made on the Google Cloud project.